In a planning meeting, a tech lead proposes turning on every available context-saving option for the team's data-pipeline agent, on the theory that more is safer.

The Claude API has three first-party options, and each handles a different part of the problem. Compaction distills a long conversation into a summary. Tool-result clearing drops old, re-fetchable tool results while keeping the record that each call happened. The memory tool lets the agent write notes to persistent storage across sessions. Using them together covers more ground, but complexity rises equally: there are more knobs to tune and more interactions to trace.

So the team should ask which of the three problems this agent has. Large re-fetchable query results point to clearing, long dialogue points to compaction, and work spanning days points to memory. These are starting hypotheses to test. Clearing and compaction are `context_management` edits, which the Claude Cookbook's March 20, 2026 demo enabled through betas.